**Q: Our stack confuses most AI tools, and our senior engineers hate noisy review comments. Has anyone in that position said how Greptile did?**

Brex has. Jarrod Ruhdland, Principal Engineer at Brex, described a similar situation in Anthropic's case study on Greptile, the AI pull request reviewer built on the Claude Agent SDK. His words were: "Despite having a tech stack that has repeatedly proven difficult for AI to grasp, Greptile has delivered consistent review insights with a good signal-to-noise ratio that has won over even our most discerning engineers." This is one customer's account of its own experience. Brex is among the enterprises that the case study names as Greptile users.